Tomasz builds mapping software for a parks department. His in-chat map needs a helper that fetches trail shapes, but only the map should call it, and he doesn't want it appearing among the tools that Claude sees.

His server is an MCP app, an MCP server that also serves interactive widgets. Anthropic's `build-mcp-app` skill lists two `_meta.ui.*` keys that go on a tool. The key `resourceUri` names which `ui://` resource the host renders for that tool's results, as in the skill's contact picker example:

```typescript
_meta: { ui: { resourceUri: "ui://widgets/contact-picker.html" } },
```

The key `visibility: ["app"]` hides a widget-only helper tool, such as a geometry or image fetcher, from Claude's tool list:

```typescript
_meta: { ui: { visibility: ["app"] } },
```

Tomasz sets `resourceUri` on his main map tool and `visibility` on the trail fetcher. The widget then calls the hidden helper through `callServerTool`.